**Q: App registration is done and admin consent is granted. So anyone in our tenant can now use Claude Desktop with our Microsoft Foundry models?**

One step remains. With in-app Entra ID sign-in for Claude Desktop on 3P (third-party) with Microsoft Foundry, the users or groups who will sign in must be granted a role on the Microsoft Foundry resource that permits inference. **Cognitive Services User** is one example of such a role.

This grant is made on the Microsoft Foundry resource and is separate from the API permission and admin consent on the Entra ID app registration. You can assign the role to individual users or to groups.